**Updating many groups for one Plugin without 503s**

A script that updates one Plugin's installation setting for several RBAC Groups in parallel may see some requests come back with `503` and not take effect. The server works through simultaneous writes for the same Plugin in sequence and can turn some of them away. Sending that Plugin's writes one after the other is the recommended pattern for `POST /v1/organizations/plugins/{plugin_id}/installation_settings/{target}`, the Set Plugin Installation Setting endpoint of the Claude Enterprise-only Plugins API.